**Appending the assistant content has always been enough to continue a paused Claude turn. That can't depend on which betas I enable, can it?**

It can. `pause_turn` is the Claude Messages API stop reason for a server-tool loop that reached its iteration limit, and the append-and-resend method applies to ordinary requests. Resumable Messages, a beta feature that lets one turn span several requests, changes the procedure: when a request enables it, you carry on after `pause_turn` by using the response's resumption token. A continuation request that has Resumable Messages enabled but supplies no token can be rejected with a 400 error. So if you switch the beta on for an agent that uses server tools such as web search, update its pause handling to resume with the token.